Predefined agents that an agent lists are part of the async tools model check in Claude Managed Agents (beta, header `managed-agents-2026-04-01`). At session creation, the API looks at the model of every listed predefined agent, whether or not the session ever starts it. If one uses a model without async tools support, creation fails with a 400 whose message contains `does not support async tools` and names the model. Choose a supported model or omit `async_tools`.